Sometimes a developer comparing Claude models wants only a rough sense of speed, without looking at the rates at which input and output tokens are handled each second. The measurement for that purpose takes the time needed for the model to process the prompt and produce its response, and it leaves the tokens-per-second figures out of consideration. On Claude Platform this broad indicator of model speed is known as baseline latency.